# How to cut interruptions in a Claude Code session

**1. Confirm there is a problem.** Claude Code's defaults are worth keeping until a task uses more time, tokens or interruptions than it is worth. At that point, run `/usage` in the session. The cause is usually one of four defaults: the permission mode (auto mode for interactive terminal and VS Code sessions), the model and effort (Claude Opus at medium effort on most plans and providers), delegation to subagents, or compaction of the growing conversation. The steps below deal with the permission mode.

**2. In auto mode, see what was stopped.** Auto mode lets a classifier model check actions so that you are not asked about routine ones. Blocked actions are listed in `/permissions` under **Recently blocked**, and approving one there allows Claude to try it again. If auto mode has gone back to asking you, you hit its limit: three blocks back to back, or a total of twenty.

**3. In auto mode, teach the classifier your routine.** For an action that is normal in your setup, stop approving it by hand. Edit `~/.claude/settings.json` and add an ordinary English sentence to `autoMode.allow`, keeping `"$defaults"` so the built-in rules survive:

```json
{
  "autoMode": {
    "allow": [
      "$defaults",
      "Deploying to the staging namespace is fine, it's isolated from production and resets nightly"
    ]
  }
}
```

Trusted infrastructure is described the same way in `autoMode.environment`, and `/auto-mode-setup` can draft that list from your project and recent sessions. Project settings will not work for `autoMode`.

**4. In Manual mode, build an allowlist.** Manual mode asks you to approve most edits and commands. When that is too frequent, run `/fewer-permission-prompts`. It finds common read-only Bash and MCP calls in your recent transcripts and allowlists them in `.claude/settings.json`.